At least one hour must pass after a HIPAA organization's Primary Owner applies the unified HIPAA configuration before the next step of Claude Science (beta) set-up. After that wait, an Owner opens **Organization settings > Capabilities** and enables **Cloud code execution and file creation** first. The second setting reaches every member whose role is User, Admin or Owner, and its name is **Chat and Cowork unified**.